**Q: If Westlaw comes back nearly empty, reg-gap-analysis isn't supposed to quietly fill in from the web, right?**

Right. The reg-gap-analysis skill in Anthropic's privacy-legal plugin (claude-for-legal repository) has a rule called "No silent supplement." It applies when the configured legal research tool, whether Westlaw, regulator databases or a firm platform, returns few or no results for a regulation, guidance document or enforcement action. In that case the skill tells Claude to report what was found and stop. Claude is instructed not to fill the gap from web search or from model knowledge without asking first. The choice of whether to accept lower-confidence sources is left to a lawyer.